Suppose a shell still exports an outdated Claude API key, and you want the Anthropic CLI (`ant`) to authenticate with the profile that `ant auth login` saved. Assigning an empty string looks like a fix but fails: `ANTHROPIC_API_KEY=""` wins its precedence slot anyway, so the request carries an empty key. The variable must be absent from the environment, and the same goes for a stale `ANTHROPIC_AUTH_TOKEN`. For a single command, removing both is the job of `env -u`:

```sh
env -u ANTHROPIC_API_KEY -u ANTHROPIC_AUTH_TOKEN ant auth status
```